**Do I need to turn anything on in my requests to use project tags through the Claude Admin API?**

Yes. Project tags in the Claude Admin API are a beta feature, and each project tags request has to carry the beta header value `ce-project-tags-2026-10-09`. Sending it once at the start of a session isn't enough, so include it on every call, whether you are listing tag keys or setting tags on a project.

A missing beta header shows up as a `404` error, because the endpoints aren't available to a request without it. If your project tags calls all fail with `404`, confirm that `ce-project-tags-2026-10-09` is being sent.